**Q: I'm new to single-cell work. People keep telling me my combined data has "batch effects." Where do those come from, and what would scVI actually do about them?**

Batch effects are differences between cells that trace back to how the data was sourced and produced. The scRNA-seq integration reference in the scvi-tools skill of Anthropic's bio-research plugin lists four common origins: different donors or patients, different experimental batches, different technologies (10x v2 versus v3 is its example), and different studies. According to that reference, scVI and its label-aware extension scANVI address this by learning a shared latent space, one representation for the cells of all datasets, in which batch effects are removed while biological variation is preserved.